# Settings beyond the reach of the Claude Tag API

A Claude Tag Bundle's domain entries decide which requests are allowed or blocked on their way through Agent Proxy. The Claude Tag API, a beta for Claude Enterprise organizations only, can write an entry's `match` lists and its `action`. An entry can also hold settings that the API has no way to set, and any such setting makes it a *read-only entry*.

A read-only entry reports `read_only` as `true`. Reading it works normally. An update or a delete, however, is rejected with status `400` and the error code `domain_read_only`.

Two of these settings differ in how visible they are.

**A condition** is an extra test on the request, written in Common Expression Language (CEL). It appears in `match.condition`, which is `null` when the entry has none. A program can therefore display the condition, although it can neither edit nor remove the entry that holds it.

**A priority of its own** moves the entry to a different place in the order of precedence. In an environment that Anthropic hosts, Agent Proxy normally checks Bundles attached to the Slack channel, then to the workspace, then to the Slack defaults, then to wider scopes such as the organization, and stops at the first level with a matching domain entry or credential. An entry with its own priority is an exception to this order, and the API doesn't show the priority.

This matters to a program that predicts whether a request will pass. If a read-only entry matches the request, the level of its Bundle may not be enough to place it, because a priority that the program can't see may apply.